A per-task rollup is the way to read latency out of a Claude API application's existing logs. For every call, take its timestamp and its `usage` object, then group those records by the task that the call belongs to. The result describes completed tasks instead of isolated requests. Since the logs are already written, this analysis is unbilled, and it is the cheapest evidence available, ahead of reading the code and of a billed baseline run.